On the back shelf of a hardware store sit brass hinges that nobody has bought in months. The manager usually reorders everything on the supplier's sheet out of habit and asks whether the hinges belong on this order. Under the `restock` skill in Anthropic's Small Business plugin, they don't. The skill applies a rule from `inventory-planner`, the companion skill that works out what to buy: items with zero velocity, meaning no sales, are never reorder candidates. They come through on a separate slow-mover list, shown with the cash tied up in them. The reasoning, in the skill's words: "No sales means stop buying, not buy more." Flagging that idle money lets dead stock like the hinges get cleared instead of reordered.